Copying a colleague's settings file saved time for a developer wiring Claude to a museum's ticketing tools, until she noticed it carried the gift shop's identifier. She has repaired it and now needs to know whether the gift shop's side needs tidying.

Both connections are Claude Enterprise MCP tunnels. In the domain or ID correction procedure, another tunnel counts as involved, and is called the wrong tunnel, when any one of these is true:

- The install or an added host used its ID or tokens.
- Setup ran for it.
- It lists the install's certificate authority (CA).

Her install used the gift shop's ID, which is enough. She therefore compares CA fingerprints and has an Owner revoke credentials on that tunnel, keeping whatever its own installs still use. The procedure covers research preview tunnels only on release 3.0.0 or later.